**Q: privacy-legal `customize` skill: what phrases is it meant for, and what can it adjust?**

The `customize` skill in the privacy-legal plugin of anthropics/claude-for-legal is meant to be used when the user says "change my [thing]", "update my profile", "edit my playbook" or "customize". Its description names seven things it adjusts in the privacy practice profile: risk posture, escalation contacts, the playbook for data processing agreements (DPAs), privacy policy commitments, the house style for privacy impact assessments (PIAs), the process for data subject access requests (DSARs), and matter workspace paths. The direct command for the skill is `/privacy-legal:customize`.